**Q: I came across something called Scapegoat in the Claude plugin marketplace. What is it for?**

Scapegoat is a plugin whose marketplace listing describes it as "consistent code for Claude." According to that listing, the plugin puts every task through eight gates, which are stages a task passes in order, and it enforces hard lines, two examples being "test first" and "nothing silent." The stated aim is that "the same nitpick is never said twice." The listing also names a guard that holds back certain actions until you type yes, a guard against edits that cross a line, a check for a commit message and a tag, and an audit of tests.